Adriana Warsame is in her second year at university and has noticed that classmates in biology, economics and design are all experimenting with AI, mostly on their own. She would like to start something student-run that brings them together, and she wants backing from a company that makes the tools. Anthropic offers the Claude Campus Program, in which participants lead student-driven AI initiatives with support from Anthropic. It sits within the Claude Community alongside the Claude Community Ambassador role, which is organized around a city. Since Adriana's initiative would be run by students, the Campus Program is the option that matches it, and the Claude Community page invites people to join.